Nobody at the community-garden plot manager withdrew anything, yet the request they had sent Anthropic about their connector is gone. Earlier that day a teammate edited the OAuth app that the live server uses, and the edit started a review of the app.

The team is working on sign-up from your connector, a beta feature in which Claude shows a **Continue with Claude** dialog box to people who add the connector, once Anthropic turns it on. A change to the app that starts a review cancels an open connector review request. The connectors in that request return to **Test link only** or **Not approved**, which is what the team now sees in the Claude Console.

They request the connector review again after the app's review ends. During the beta, behavior can change, and Signing in with Claude might not be suitable for production use.